To test a meeting-scheduling assistant on the Claude API, a developer wrote a script that produces 400 synthetic booking requests with expected time slots. Skimming the output, he notices some meetings that end before they start. He deletes the nine he finds and adds a filter for that pattern.

When eval cases come from a generation pipeline, the thing to fix is the generator, not the filter. Bad items in the output are symptoms of something upstream. Patching or removing individual items leaves siblings of the same bug in the set, such as requests whose times are shifted by the same fault but still look plausible.

He should trace the nine cases back to the step in the script that produced the wrong times, correct that step, and regenerate the set.